**Reusing the gateway credential for a plugin marketplace (Claude Desktop)**

When a hosted `marketplace.json` lives on the same origin as the inference gateway, Claude Desktop can authenticate its fetches with the bearer credential it already presents to that gateway for inference. The arrangement is for marketplaces whose `source` is `url` and that sit on the gateway's own origin. It first appeared as a beta in v1.32352.0 (2026-08-17). To choose it, set `credentialKind` in the `allowedPluginMarketplaces` entry to `inferenceCredential`.